# Before and after: a recipe extractor leaves Claude Sonnet 4.5

A Python script pulls recipes out of web pages with structured outputs, the feature that makes a response follow a JSON schema. Moving it to Claude Sonnet 5.6 takes two fixes and loosens one constraint.

**Fix 1: the parameter.** The script passes its schema through `output_format`, which is deprecated. On Claude Sonnet 5.6 that parameter returns a 400 error unless the `structured-outputs-2025-11-13` beta header is present. The value belongs in `output_config.format`:

```python
request.setdefault("output_config", {})["format"] = request.pop("output_format")
```

Ruby names the field `output_config.format_`, Java and PHP `outputConfig.format`, and C# and Go `OutputConfig.Format`. Code from Claude Haiku 4.5 needs the same move.

**Fix 2: the schema.** Some recipes give no cooking time, so the property was written this way:

```json
{ "cook_minutes": { "type": "integer", "nullable": true } }
```

Most keywords outside JSON Schema return a 400 error on Claude Sonnet 5.6, for structured outputs and strict tools alike. Remove them. For `nullable`, write an `anyOf` that holds the original schema and a null type:

```json
{ "cook_minutes": { "anyOf": [{ "type": "integer" }, { "type": "null" }] } }
```

If the schema belonged to a tool in a running conversation, changing it would count as an edit to earlier turns.

**The looser constraint.** An `anyOf` like this one is a union type, and a recipe schema can collect many of them. Claude Sonnet 5.6 doesn't apply the limits on union-type and optional parameters that Claude 5.5 and earlier models have. It also takes up to 256 strict tools per request instead of 20. The other JSON Schema limitations are unchanged.